A wealth advisor reading a stock report finds "things could go better or worse" useless and wants to know what exactly would have to happen in each outcome. The initiating-coverage skill in Anthropic's anthropics/financial-services repository (equity-research plugin) addresses this in Task 5, Report Assembly, where Scenario Analysis is marked critical. The 1,500-2,000 word section must have specific quantified parameters for each scenario. Claude is told to write a bull (upside) case with specific parameters, catalysts, probability and valuation. The base case is the most likely scenario, given with its rationale. The bear (downside) case sets out downside triggers and parameters. A comparison table and analysis complete the section. The repository states that such outputs are drafts for review by a qualified professional and are not investment advice.